Sealed Safety Data deletion in an Amazon S3 bucket on Claude Platform has exceptions: old versions and some objects stay longer. The general rule under Enterprise Frontier Safeguards (EFS), a beta feature, is that Anthropic deletes an object from the customer's own bucket once everything in it is past the retention period of up to 28 days after the request. Sealed Safety Data means prompts, responses, and model reasoning encrypted in Anthropic's format.